To try the `ant` Claude Platform CLI straight from its source code, a contributor needs it both built and launched. One script in anthropics/anthropic-cli does the two steps together. For instance, viewing the help for `messages create` from a local checkout looks like this:

```sh
$ ./scripts/run messages create --help
```

The script at work here is `scripts/run`, which the contributing guide lists under running the CLI locally.